**Our runbook for key rotation says to stop all live agent sessions and recreate them afterwards. Is that step still needed with vaults?**

You can drop it. Claude Managed Agents (beta) re-resolves vault credentials periodically, both during a session and during the lifecycle of the vault, the per-user collection that stores them. As a result, rotating a credential, archiving it or deleting it takes effect in sessions that are already running, with no restart. Because re-resolution is periodic, the change arrives through that cycle.

The same mechanism handles expiry for one credential type. When an `mcp_oauth` credential (an OAuth token for an MCP server) is re-resolved and its access token has expired, the token is refreshed. A failed refresh emits the `vault_credential.refresh_failed` event.